**Q: How do I plug the `RemoteVideoHandler` leak in the Zoom Video SDK C++/CLI wrapper? Code, please.**

Track handlers by user ID. The Zoom plugin's "UI Integration Guide for Zoom Video SDK Windows" (Anthropic's knowledge-work-plugins repository) adds an `m_remoteHandlers` map to `ZoomSDKManager.h`. `SubscribeToUserVideo` stores each new handler in it. `UnsubscribeFromUserVideo` looks the handler up, passes it to `videoPipe->unSubscribe(handler)`, deletes it and removes the map entry.

```cpp
// ZoomSDKManager.h - Add member to track handlers
private:
    std::map<String^, RemoteVideoHandler*> m_remoteHandlers;

// In SubscribeToUserVideo
RemoteVideoHandler* remoteHandler = new RemoteVideoHandler(this, userId);
m_remoteHandlers[userId] = remoteHandler;  // Store for later cleanup

// In UnsubscribeFromUserVideo
if (m_remoteHandlers.ContainsKey(userId)) {
    RemoteVideoHandler* handler = m_remoteHandlers[userId];
    videoPipe->unSubscribe(handler);  // Pass actual handler
    delete handler;
    m_remoteHandlers.Remove(userId);
}
```